A community theater volunteer inherited a ticket sales spreadsheet with inconsistent dates and names typed three different ways. Spreadsheets intimidate him, and he couldn't spot a flawed calculation if he saw one.

Claude Academy's Claude 101 course has advice for people who aren't comfortable with data: use AI the way you would work with a data analyst on your team. Bring your question or idea and ask specifically what a solution could look like. The course points to AI's strength in coding, which helps with tasks such as writing Excel formulas and reformatting messy data.

The volunteer might ask Claude, "I want to know which shows sold best. What could a solution look like with this spreadsheet?" As the work proceeds, he should keep asking for clarifications and explanations, so that he can follow the process and understand the final output.